**Confirming a hashing implementation with known outputs**

To confirm that a verifier for the beta Access Transparency transparency log (Claude Compliance API) hashes entries correctly, run this Python check. Each line prints a base64 leaf hash, the hash of a version byte plus canonical JSON.

```python
import base64, hashlib

head = '{"accessed_at":"2025-07-08T18:39:58Z","accessor_department":"Trust & Safety","actor":{"email_address":null,"type":"anthropic_actor"},"created_at":"2025-07-08T18:40:00Z","id":"activity_01GPXmAhizavrUuoXNn3tzeA","organization_id":"org_015gtSHLz269eTwgrH8NX5yk","organization_uuid":"25f6429a-3293-49bf-afed-cb312911554b","reason_code":"safety_review","resource_details":{"id":"msg_01HXAMPLE12345678","parent":null,"type":"message"},"type":"anthropic_access",'
extra = '"user_profile_id":"uprof_01H7Z9W1CEpdPaGUP2rbg1XD",'
tail = '"workspace_id":"wrkspc_01PaGUP2rbg1XDh7Z9W1CEpd"}'

def h(version, text):
    entry = bytes([version]) + text.encode("utf-8")
    return base64.b64encode(hashlib.sha256(b"\x00" + entry).digest()).decode()

print(h(0x01, head + tail))          # 6ro7vTcFq+sYDZiiGvZaFetUIoMSLig3DGDrCKK1HFU=
print(h(0x02, head + tail))          # 1iKC1LbEakcNTfp8OwW4LtItQu4+/K/pzaDDLVIA5XE=
print(h(0x02, head + extra + tail))  # onAlpkDfdXmHPvbffiTpHAgBacf/mJCzTfNDibDrYp4=
```

The third input has 12 keys, with `user_profile_id` after `type` and before `workspace_id`. These three hashes are the canonicalization test vectors.